MagicSchool's IEP generator, which drafts Individual Education Plans from teacher observations, features in a story that founder Adeel Khan heard at a conference. A teacher approached him and said that her colleague had quit, leaving her with numerous IEPs to complete in two weeks. She told Khan that the generator prevented her from quitting too. Anthropic's case study of MagicSchool, a Claude-powered K-12 platform, uses the account to illustrate its impact on special education.